**Worked Example: Turning a Text Dump into Bullets on a Pitch Deck Slide**

The formatting standards in the pitch-deck skill of the Pitch Agent plugin (Anthropic's anthropics/financial-services repository) say to avoid unstructured text dumps and to break slide content into scannable bullet points. Their illustration of the incorrect structure lists language learning categories as plain lines:

```
Consumer mobile/web apps (Duolingo, Babbel, Memrise, Busuu)
B2B enterprise platforms (Speexx, Rosetta Stone Enterprise)
Online tutoring marketplaces (Preply, italki, Cambly)
```

The illustrative correct structure places a symbol before each category and indents the parenthetical examples on the line below:

```
✓  Consumer mobile and web language learning apps
   (Duolingo, Babbel, Memrise, Busuu)
✓  B2B enterprise language training platforms
   (goFLUENT, Speexx, Learnship)
✓  Online tutoring marketplaces
   (italki, Preply, Cambly)
```

In the skill's symbol guidelines, the checkmark ✓ marks included or positive items, meaning items within scope or features present. A box listing items outside scope or absent features would use the cross ×. General enumeration and commentary take •, process steps and rankings take 1. 2. 3., and secondary points under a main bullet take ‣ or –. These choices are to be adapted to the conventions that the template already uses.

All three bullets in the corrected box carry the same symbol, as the consistency rule requires unless bullets are intentionally differentiated. The rule also calls for one indent level for primary bullets, one bullet size, the same spacing between bullet and text, and the same font size for bullet text at the same level.

The box also fits the density limits. It has three bullets against a maximum of 6-7 per content box (adjusted based on space), and each bullet stays within the 2-line maximum. Parenthetical examples may go on the same line or indented below, and line breaks should be adjusted so that no orphan word, a single word on a new line, remains.